Hoping to dodge an HTTP 400, the developer of a university course-feedback analyzer moved the failing requests on Claude Fable 5.2 from live calls into Batches. They failed there as well. Each one carried this:

```json
{"type": "tool", "name": "record_theme"}
```

That `tool_choice` value forces a specific tool, and the model rejects forced tool use wherever the request is sent. On Claude Fable 5.2, Claude Mythos 5.2, Claude Fable 5.1, Claude Mythos 5.1, Claude Opus 5.6, Claude Opus 5.5, Claude Sonnet 5.6 and Claude Sonnet 5.5, types `any` and `tool` return a 400, including on `count_tokens` and in Batches.

The usable types on these models are `auto`, where Claude decides, and `none`, where tools cannot be used. The analyzer can send `{"type": "auto"}`, ask for `record_theme` in the prompt, and resubmit items where no call came back.